**Which companies does Anthropic's retail AI guide use as case studies?**

Three companies appear as real-world examples of Claude deployments in Anthropic's "The Enterprise AI Transformation Guide for Retail." The first is Shopify, a global e-commerce platform, where Claude powers the merchant assistant Sidekick. The second is L'Oréal, a global beauty company, which uses Claude to orchestrate agents for business data analysis. The third is Lotte Homeshopping, a Korean home shopping operator, which deployed a Claude-powered assistant named Moni for its partner suppliers. The guide presents them as illustrations of retail and e-commerce organizations reimagining core workflows around AI capabilities.